**`claude plugin eval --help` and the less common options**

`claude plugin eval --help` prints the complete option set for the Claude Code command that runs a plugin's eval cases (v2.1.269 or later). Beyond commonly used options such as `--runs` and `--threshold`, the command accepts `--case`, `--tag`, `--output-dir`, `--report`, `--allow-real-servers`, `--keep-temp`, and `--verbose`.

```bash
claude plugin eval --help
```

When you use `--tag`, write the target first so it isn't read as a tag.